**Does `--kill-session-after-min` still kill Claude Code sessions on the spot?**

*I remember this runner flag terminating a session the moment the clock ran out, so I've avoided it. Still true?*

That was the behavior before Claude Code v2.1.260, when the self-hosted runner terminated a session at the limit. On v2.1.260 or later, a session that reaches the wall-clock limit set by `--kill-session-after-min` is released, so it can resume on its user's next message. Termination happens only if the session is still on the runner when the grace window set by `SELF_HOSTED_RUNNER_MAX_LIFETIME_GRACE_MS` ends.

Check which version your runners have before relying on the release. The runner is the process that executes Claude Code cloud sessions on your hosts in a self-hosted environment, in public beta on Team and Enterprise plans.